**We got "Risk detection limit reached" on self-hosted Managed Agents. I assumed it resets at midnight our local time, but is that right?**

No, the reset is at 12:00 AM UTC. The message means that risk detection hit its daily spend limit. You may also see **Couldn't check any sessions** on the page.

Wait for the UTC reset, then either click **Run check** or let the daily check run. A check that reaches the spend limit doesn't send an email about flagged sessions.

To stay under the limit in the future, ask an administrator to select fewer agents for risk detection.